A market research firm submits survey answers to the Claude Message Batches API. The developer counts three submitted batches, assumes that only three slots in the queue are taken, and is surprised to be close to the limit.

The processing queue limit counts batch requests, and a "batch request" is one part of a Message Batch. A single batch can hold thousands of them, and every one counts. Three batches of 60,000 requests each place 180,000 batch requests in the queue, near the Start tier maximum of 200,000.

Each batch request remains in the processing queue until the model has successfully processed it. The firm's scheduler should therefore total the requests still awaiting successful processing across all its batches, and submit more work only when that total leaves enough room.